**Plan mode, WebFetch, and artifact reads**

Plan mode in Claude Code adds a check for artifacts, the interactive pages that sessions publish to claude.ai. When someone else in your organization made the artifact, Claude Code asks you before the Artifact tool reads it, in addition to any prompt your permission mode or rules call for. If Claude reads the artifact with WebFetch, the prompting rules that WebFetch already has still apply.